**Is it `authorizationToken` or `authorization_token`? I keep seeing both in Managed Agents PHP code and assumed one was a typo.**

Both are correct, depending on position. In the vault and repository calls of the Claude Managed Agents PHP SDK (beta namespace), named arguments use camelCase: `vaultID`, `displayName`, `sessionID`, `authorizationToken`. Keys inside plain arrays such as `auth` and `resources` use snake_case: `mcp_server_url`, `access_token`, `mount_path`, `authorization_token`.

```php
// Array keys: snake_case
$resources = [[
    'type' => 'github_repository',
    'url' => 'https://github.com/org/repo',
    'mount_path' => '/workspace/repo',
    'authorization_token' => 'ghp_your_github_token',
]];

// Named arguments: camelCase
$client->beta->sessions->resources->update(
    $repoResourceId,
    sessionID: $session->id,
    authorizationToken: 'ghp_your_new_github_token',
);
```

The same GitHub token is therefore spelled `authorization_token` when mounting a repository and `authorizationToken` when rotating it.